Ferdinand, a backend developer, compares screens with a colleague. In Claude Code's `/model` picker, both see a Default row labeled Org default, but the model names differ. He assumed the label meant one company-wide choice.

Their employer is on a Claude Enterprise plan and uses the organization default model feature, which needs Claude Code v2.1.196 or later. Admins can set the default for the entire organization or for a custom role, and the Default row shows the chosen model's name with the same Org default label in both cases. The label alone doesn't reveal which level it came from.

Two rules decide what a member sees. A role default covers the members of that custom role and wins over the organization-wide default. If a member holds several roles with different defaults, the most capable model applies. Different roles can therefore account for what Ferdinand and his colleague found.